**Designing a header builder for raw Claude API requests. Which headers should be constants, and which need an `if`?**

Two need a condition. Add `anthropic-beta`, holding the beta feature IDs, when the request uses beta features. Add `anthropic-workspace-id`, holding a `wrkspc_...` workspace ID, when the API key is scoped to the whole organization. That second branch needs one more check, because Admin API requests refuse `anthropic-workspace-id` and must go out without it.

Notice that the two conditions look at different things. The beta header depends on what the request does, while the workspace header depends on the key's scope and on whether the call goes to the Admin API.

The unconditional part of your builder is `Content-Type: application/json`, `x-api-key` with your key, and `anthropic-version: 2026-10-21`.